**Q: Our MCP server has relied on `sampling/createMessage` for a while, and I've always treated it as a stable, permanent part of the protocol. A colleague says it's on the way out. Who's right?**

Your colleague is right. Sampling, the Model Context Protocol feature in which a server asks the client to run an LLM generation for it, is deprecated as of protocol version 2026-07-28 under SEP-2577. The deprecation covers the `sampling/createMessage` method along with its types `CreateMessageRequest` and `CreateMessageRequestParams`.

Deprecated does not mean already gone. The 2026-07-28 specification still defines these types, and sampling remains in the specification for at least twelve months. Twelve months is the stated minimum, so you shouldn't count on the feature as permanent. MCP's deprecated features registry is the place to follow its status.